**What does a preserved-thinking replay cost, and why are the responses so short?**

Every request replayed against the Claude API's `/v1/messages` endpoint is billed. Estimate the total as the number of requests times their input size at current rates. Fetch those rates fresh instead of relying on remembered ones, and get the measurement budget approved before the first run.

The short responses are deliberate. On models such as Claude Fable 5.1, preserved thinking checks whether the conversation before each replayed thinking block is unchanged, and that verdict is decided before the first output token. A long answer would add nothing to the test, so the replay script `drop_block_probe.py` caps `max_tokens` at 16 by default.